Claude Fable 5.2 and Claude Sonnet 5.6 are both in the current Claude lineup, with a 1M-token context window, 128K synchronous max output and always-on adaptive thinking. Claude Fable 5.2 costs $8 input and $40 output per million tokens, defaults to `high` effort on the Claude API, and has a June 2026 knowledge cutoff. Claude Sonnet 5.6 costs $2 and $10, defaults to `medium`, and has an October 2026 cutoff.